**Q: Well, that was humbling. My first Claude prompt scored terribly in my evaluation run. Did I mess something up badly?**

A low baseline score, meaning the score of your first unrefined prompt, is no reason to be discouraged. It leaves plenty of room to demonstrate improvement. In Claude Academy's course Claude with Google Cloud's Vertex AI, the initial prompt in the athlete meal-planning example averaged 2.3 out of 10 across 50 test cases, with a 0.0 percent pass rate. The course calls that score perfect for a starting point. With your baseline recorded, you can begin applying prompt engineering techniques and re-evaluating to see whether the scores rise.